Two radio stations with one parent company compete for the same morning listeners, and each stores show plans for Claude to work from. The group's engineer gave each station a workspace and is now choosing between AWS and Google Cloud.

For files kept with the Files API, the choice matters, because on both platforms the cloud provider's IAM (its access-control system) decides who can get into a workspace.

On Claude Platform on AWS, an IAM policy can name a workspace to grant or deny access to it. Each station's staff can be allowed into their own workspace and refused the other.

On Claude Models on Google Cloud (Anthropic managed), an IAM role applies to every workspace in the Google Cloud project. Two workspaces inside one project would not limit who can read, use or manage their resources, so that layout would not keep the show plans apart.